**Q: Suppose upstream deletes a release or back-patches an old version. Bump-plugin-shas won't roll my pin backward, will it? And what wins if the plugin is also frozen?**

It will not. In the `bump-plugin-shas` action from anthropics/claude-plugins-community, bumps for entries flagged `releases-only` are forward-only. A "latest" release that is not ahead of the current pin, as can happen with a chronological back-patch or a deleted release, is refused. As for the freeze, the `freeze-shas` input takes precedence, so a name that appears in both lists stays frozen at its current SHA. The two mechanisms differ in strength: `freeze-shas` is a hard hold, while a `releases-only` entry still bumps automatically once the developer cuts a release.